`CLAUDE_CODE_SESSION_ACCESS_TOKEN`, the JWT that Anthropic signs for each Claude Code session in a self-hosted environment, can be verified in either of two places. Services on your network verify it cryptographically against the keys Anthropic publishes. Wrapper scripts inside the session have another option: they can use the decoder built into the runner binary. Self-hosted environments run cloud sessions on infrastructure you operate and are in public beta on Team and Enterprise plans.